Nadia, a tech lead, realized she had given Claude Code the wrong migration plan after several helpers were already working on it in the background. One of them was waiting on a permission prompt, and she wanted them all halted at once.

Claude Code's `chat:killAgents` action does this. Its default shortcut is Ctrl+X Ctrl+K, in the `Chat` context. It stops all running background subagents in the current session. To confirm, she must press the shortcut twice within 3 seconds. The open permission prompt is no obstacle, because the shortcut can be pressed while a background subagent's permission prompt is showing.

There is a second effect to know about before using it: `chat:killAgents` also turns off artifact auto-replies for the rest of the session.